# Worked example: logging what triggered each turn (TypeScript Agent SDK)

An application built on `@anthropic-ai/claude-agent-sdk` needs a log line that explains why each turn ran. The `SDKResultMessage` for a turn carries the `origin` that Claude Code assigned. Its type is `SDKMessageOrigin`, the provenance of a user-role message, which also appears as `origin` on `SDKUserMessage`. A switch over the seven `kind` values produces the line.

```typescript
function describe(origin: SDKMessageOrigin): string {
  switch (origin.kind) {
    case "human": return "typed by the user";
    case "channel": return `channel message from MCP server ${origin.server}`;
    case "peer": return "another Claude Code agent";
    case "coordinator": return "agent team coordinator";
    case "auto-continuation": return "continued without fresh user input";
    case "unclassified": return "marked as not from the user";
    case "task-notification":
      return `notification ${origin.subkind ?? ""} ${origin.fireReason ?? ""} ${origin.runId ?? ""}`;
  }
}
```

A message arriving on a channel logs its source MCP server from `server`. A message from a team coordinator in an agent team logs as `coordinator`. A command result that triggers a follow-up prompt produces a synthetic `auto-continuation` turn.

The `task-notification` branch handles synthetic turns for deliveries with no fresh user prompt, such as a finished background task, plus prompts the application declares as scheduled runs. Its `subkind`, `fireReason` and `runId` are optional. `subkind` marks what raised the notification and requires Claude Code v2.1.213 or later: `scheduled-trigger`, `peer-send-message` (v2.1.224 or later) or `external-event` (v2.1.330 or later).

The application reads seven kinds but sends only two: `{ kind: "human" }` for typed input, and `{ kind: "task-notification", subkind: "scheduled-trigger" }` for a scheduled run it declares (Agent SDK v0.3.280 or later). The others belong to Claude Code and Anthropic servers, and setting one makes Claude read the message as the user's by default.